An engineering lead is writing onboarding notes for her team's Claude Code setup, and new hires keep asking why the info bar at the bottom changes at some moments and stays still at others. She wants an accurate list.

That bar is the Claude Code status line, whose content comes from the script set as `command` under `statusLine` in settings. After the run at session start, Claude Code runs the script again on update triggers, including these:

* a new assistant message arrives
* `/compact` finishes
* the permission mode changes
* Vim mode toggles
* someone changes the `command` in the `statusLine` settings
* a `refreshInterval` timer elapses, if one is set

The timer is optional. `refreshInterval` takes a number of seconds, with a minimum of `1`, and when it is left unset the script runs only on events.